Claude Desktop, by default, reads its own proxy settings, for example the operating system's or a proxy auto-config (PAC) file. From these it passes a single address to local Code tab sessions: the HTTP or HTTPS proxy, if there is one, for the host that receives the sessions' model requests. Claude Code then sends its requests through that proxy unless the host is on the `NO_PROXY` list. gRPC telemetry is an exception and can connect directly.